The agent configuration fields of Claude Managed Agents (beta) number nine:

- `name` (required): a human-readable name
- `model` (required): the Claude model powering the agent
- `system`: the system prompt
- `tools`: pre-built, MCP and custom tools
- `mcp_servers`: servers with third-party capabilities
- `skills`: domain-specific context
- `multiagent`: handing work to other agents
- `description`: what the agent does
- `metadata`: your own key-value pairs

The seven fields not marked as required can be omitted.